# Listing an organization's telemetry destinations with the Claude API

An organization on the Claude API can have telemetry destinations, the objects used for OpenTelemetry export. The List Telemetry Destinations endpoint reads them back. It is a `GET` request to `/v1/organizations/telemetry_destinations`, and it returns the organization's destinations with the newest first. A caller can also narrow the list to destinations that cover particular workspaces.

The simplest call needs no query parameters:

```bash
curl https://api.anthropic.com/v1/organizations/telemetry_destinations \
    -H 'anthropic-version: 2026-10-21' \
    -H "Authorization: Bearer $ANTHROPIC_API_KEY"
```

The API key travels as a bearer token in the `Authorization` header. The `anthropic-version` header appears in this call, but it is optional for this endpoint.

A successful response has two top-level fields. `data` is an array of TelemetryDestination objects for the current page, ordered newest first. `next_page` is a string cursor that points to the following page, and it is null when the current page is the last one. A call without the `limit` query parameter returns up to 20 destinations per page; `limit` is an int32 that accepts values from 1 to 1,000.

In the example response for this endpoint, each entry in `data` carries these fields:

- `id`, and `type` with the value `"telemetry_destination"`
- `display_name` and `endpoint_url`
- `header_names`, an array of strings
- `state`, such as `{"type": "enabled"}`
- `workspaces`, such as `{"type": "all"}`
- `traces` and `delivery_health`, both nested objects
- `created_at` and `updated_at` timestamps